Compose-style prompts, as the QuickDesign skill's avatar reference defines them, ask the image model to build a frame, for example "Compose a vertical 9:16 UGC selfie frame using two references...". The reference, in the quickdesign plugin of anthropics/claude-plugins-community, says such prompts make `nano-banana-2` / Gemini Flash Image render a fresh image inspired by the reference pictures. The person's identity survives, but the original photo's lighting, grain and lo-fi authenticity are gone, and the output feels polished and synthetic.